The cash balance in a nonprofit's books does not match the figure from the bank, and the bookkeeper needs to find which items account for the gap. In the Finance plugin for Claude, the command to run is:

```
/reconciliation
```

It compares GL (general ledger) balances to subledger, bank or third-party balances and identifies reconciling items, the entries that explain the difference between the two figures. The bookkeeper supplies the ledger balance and the bank figures, either by pasting the data, uploading files, or connecting a spreadsheet tool via MCP. The same command applies when the comparison is against a subledger or a third party's balance. As with every output of the Finance plugin, a qualified financial professional should review the result before it is used in reporting or filings.